**`VideoPreviewHandler` and the gcroot pattern**

`VideoPreviewHandler` is a native class in the Zoom Video SDK WinForms wrapper shown by the Zoom plugin's UI Integration Guide. It derives from `IZoomVideoSDKRawDataPipeDelegate` and illustrates the gcroot pattern, which turns native callbacks into managed events. The class stores the managed wrapper, `ZoomSDKManager`, in a `gcroot` member, and that member prevents the wrapper from being garbage collected.

```cpp
class VideoPreviewHandler : public IZoomVideoSDKRawDataPipeDelegate {
private:
    gcroot<ZoomSDKManager^> m_managedHandler;  // Prevents GC
    
public:
    VideoPreviewHandler(ZoomSDKManager^ handler) : m_managedHandler(handler) {}
```